`cache_control` has two candidate locations when the Claude API beta `inline-tools-2026-09-15` is used to define a tool by value, that is, with its full definition inside a `tool_addition` block of a system message. The marker may be attached to the `tool_addition` block itself, or it may be placed within the definition. Only one of the two may carry it. A definition that sets `defer_loading: true` is deferred and must never carry the marker.